The team behind a real-time esports strategy coach on `claude-fable-5-1` decided not to touch their request code before a tournament weekend. Their Claude API calls leave `thinking.block_binding.prefix_mismatch_behavior` unset. That beta setting decides what happens when a thinking block fails the prefix check, for example because content before the block changed.

An empty error log doesn't settle the question. With the setting unset, failing thinking can reach Claude, so the team should watch production traffic for it.

The alternative is handling the failure in code. They would send the header `anthropic-beta: thinking-binding-controls-2026-08-01` and `"error"` on every request, so each failure becomes a 400 saying "The block is bound to a different conversation". The app logs it, switches that conversation to `"drop_block"` for later requests, stores the choice, and resends once so the player's session carries on.